Before writing any code, a developer sketches how a 3D-printing shop's assistant should slice a large model file for several minutes and still chat with the customer. She needs the order of the messages.

Async tools on the Messages API, here with Claude Opus 5, follow this sequence:

1. Claude calls the slicing tool with a `tool_use` block.
2. The app starts the slicing and sends a `tool_result` block with `status: "running"`.
3. The conversation goes on. Claude can make other calls and reply to the customer, and then it waits or ends its turn.
4. When slicing returns its output, the app sends the outcome in another `tool_result` block.
5. Claude answers.

The app runs the slicing and decides when step 4 happens. The feature is stable on select models.